**Q: Why can't I just paste the Box client secret into the Enterprise Admin Console? Putting a script on every Claude Desktop machine seems like a detour.**

The Enterprise Admin Console stores client secrets only for Google Desktop-app clients, so it won't hold the secret of a Box client. The secret is still needed: Box's MCP server requires an OAuth client created by a Box admin, and Box's token endpoint requires that client's secret.

For Claude Desktop on third-party inference, a client secret helper script fills the gap. Each device has a script that prints the secret, and the console entry holds the script's full path in the **Client secret helper script** field. Organizations that manage configuration through MDM or a bootstrap server instead of the console can put the secret inline in the Box entry.